Headcount is a useful guide when a nonprofit picks a template for the policy that governs staff use of Claude. Under 50 staff, a single page is enough for most organizations. Bigger ones tend to want a fuller document and usually start from NTEN's AI for nonprofits resource hub, where both NTEN's template and ANB Advisory Group's can be downloaded. An organization that just needs a starting point can use the AI use policy template that Anthropic offers, or its Google Docs version if there is no Claude account yet.